Each extra `cache_control` breakpoint brings its own lookback window in Claude prompt caching, a backward search of up to 20 positions for an existing cache entry. In a 35-block Messages API request, the breakpoint on block 35 reaches back only to block 16, while a second one on block 15 opens a new window and finds an entry written there on an earlier turn. A window can discover only what earlier requests wrote, so add the second breakpoint near that position from the start and let a write accumulate before it is needed.